**Does ordering matter? A teammate says we can set up OpenTelemetry whenever we like during our Ruby worker's run, even after it has started calling Claude.**

Ordering does matter. With the Anthropic Ruby SDK, the OpenTelemetry tracer provider has to be registered before the first call that should be traced. Registration is done in an `OpenTelemetry::SDK.configure do |config| ... end` block. Once that block has run, a plain `Anthropic::Client.new` with no tracing arguments can be created:

```ruby
require "anthropic"
require "opentelemetry/sdk"

OpenTelemetry::SDK.configure do |config|
  config.add_span_processor(
    OpenTelemetry::SDK::Trace::Export::SimpleSpanProcessor.new(
      OpenTelemetry::SDK::Trace::Export::ConsoleSpanExporter.new
    )
  )
end

client = Anthropic::Client.new
```

The span processor in this block prints each span, the record of one traced operation, to the console. For your worker, move the block ahead of the first Claude call you want traced.